A paging loop that exits at the first short or empty page can miss Claude Platform user profiles. Before the list is finished, a response might hold zero profiles or a smaller number than the requested `limit`. Counting results therefore doesn't show whether more remain. The loop should stop only once a response returns `null` in `next_page`.